An astronomy club's observation logger has a recovery branch for Claude replies that break the expected JSON shape, and it has never fired. Its author wants to force the failure once. With structured outputs on the Claude API, a short prompt plus this raw JSON schema produces `stop_reason: "schema_enforcement_failed"`:

```json
{
  "type": "object",
  "properties": {
    "next": { "$ref": "#" }
  },
  "required": ["next"],
  "additionalProperties": false
}
```

Every object requires `next`, and `next` points back to the root. Two settings matter. The model has to be one that returns this stop reason, which comes from models later than Claude 5.5. `max_tokens` has to be 1,024 or more, since a smaller limit can end the request first. Recursive schemas aren't supported, and although the API accepts this particular one, it belongs in the test and nowhere else.